**I'd like to stop my Claude Managed Agents deployment from running on a timer, without getting rid of it. How?**

Send `schedule` as null to the beta Update Deployment endpoint, `POST /v1/deployments/{deployment_id}`. That clears the cron schedule and reverts the deployment to manual-only:

```json
{"schedule": null}
```

Leaving `schedule` out of the body does something different: it preserves whatever schedule is already set. If you later send a schedule object, remember that it is a full replacement and is not merged with the existing one. A complete example is `{"expression": "0 9 * * 1-5", "timezone": "America/Los_Angeles", "type": "cron"}`.